**Which Claude API version does a Python client ask for?**

The API version attached to a request from the Anthropic Python SDK follows the SDK's own major version. A developer doesn't have to supply it, because the SDK adds it to Claude API requests by default. It travels as a default header named `anthropic-version`.